# Design note: running PR Steward widely with little noise

**Goal.** A developer wants PR Steward, the agent that pushes fixes to the GitHub pull requests they open, to pick up as many of those pull requests as possible, to post fewer comments, and to remain steerable when one pull request needs special handling.

**Coverage.** The developer selects **Act on its own** under **PR Steward** in **Settings > Code** on claude.ai. With this option PR Steward starts on each eligible pull request they open. Repositories that an Owner or Claude Ship admin set to **Manual** are included. **Customize** was considered and rejected for this goal, since it leaves the decision to start with each repository's own setting. The selection has to be made explicitly: the page shows **Act on its own** as selected from the outset, but repository settings govern until the developer chooses.

**Noise.** The developer mutes PR Steward. Muting doesn't stop the work. It drops most comments that do nothing but report progress, for example the first comment on a pull request and the comment after the merge. Replies in review threads, answers to questions, and comments about something that needs the developer's attention still arrive. Because progress comments are where PR Steward names the commits to revert, a muted developer who wants to undo a push looks for the fix in the pull request's commit list.

**Exceptions.** For one pull request that they opened, the developer writes a comment that begins with `@claude` and states the request:

```text
@claude only fix the lint failures. I'm still working on the tests.
```

To take a pull request back entirely, they remove the `claude-pr-steward-watching` label or comment `@claude stop`.